To signal an error or a destructive action in a Zoom Team Chat chatbot card, the recommended color is red, `#ef4444`. Warnings get orange, `#f59e0b`, informational content gets blue, `#3b82f6`, and success gets green, `#10b981`. Colors picked at random, without meaning, are discouraged. This mapping is the color usage guidance in the message card reference of the Zoom plugin's team-chat skill, whose error notification example gives a grouped `section` a red sidebar:

```javascript
{
  "type": "section",
  "sidebar_color": "#ef4444",
  "sections": [
    { "type": "message", "text": "Database connection failed" }
  ]
}
```